`ToolResultBlockParam` is the Python SDK type for a tool result in the Claude Messages API. Each has `"type": "tool_result"`, a `tool_use_id` taken from the call's `block.id`, and `content`. One is built per `tool_use` block, and all are sent in a single user message:

```python
results: list[ToolResultBlockParam] = [
    {
        "type": "tool_result",
        "tool_use_id": block.id,
        "content": RECORDS.get(str(block.input["id"]), "Not found"),
    }
    for block in response.content
    if block.type == "tool_use"
]
messages.append({"role": "user", "content": results})
```

`RECORDS` is the application's dictionary of product and supplier records.